**Worked example: a long browser task in the Claude in Chrome side panel**

Dana has a Max plan and uses Claude in Chrome, Anthropic's Chrome extension, from the side panel. On her plan the panel runs as a Claude Cowork session. She asks Claude to go through a long list of product pages and collect details from each one.

The task proceeds with few interruptions. That is expected, because the Cowork side panel defaults to "Automatically approve" mode, where Claude carries on continuously and pauses only for an action that needs her approval.

Partway through, performance drops. Dana has many unrelated tabs open, so she closes the ones she doesn't need, which frees browser resources. She also splits the job into smaller steps, handing over a few pages at a time. Those are the two remedies for performance issues in Claude in Chrome.

Later, some actions on one page stop working correctly. For this symptom she confirms that she runs the latest version of Chrome, disables another extension that might be interfering with webpage interaction, refreshes the page and starts the task over.

Afterward she notices that the session used a larger share of her plan limit than her ordinary chats with Claude do. Two things account for it. Browser interactions are more compute-intensive than regular chats, so the extension can be expected to consume more of the limit. Long-running workflows can also continue for extended periods, which may use more of the allocation still. This usage counts against the same plan limits that apply to her use of Claude and Claude Code, because limits apply across the different interfaces.